After redesigning the sign-up page of a language-learning app, a product manager sees completions tick upward. She cannot tell whether the redesign helped or whether the numbers would have wobbled that way anyhow. The tool for this question is hypothesis testing. According to the statistical-analysis skill in Anthropic's Data Analyst plugin, hypothesis testing is used when you need to determine whether an observed difference is likely real or could be due to random chance. The skill names three common scenarios. With A/B test results, the question is whether variant B is better than variant A. In a before/after comparison, it is whether a product change moved the metric, which is the product manager's case. In a segment comparison, it is whether one group differs from another, for instance whether enterprise customers really have higher retention.